**Q: Since we added the self-hosted Agent Proxy, a database client in our Claude Code sessions can't connect, and another tool rejects HTTPS certificates. What's going on?**

These are two separate effects of the setup. The runner egress rule, which limits where sessions on a runner can connect, blocks programs that connect without the proxy. Database clients fall into that group, as do tools that ignore the session's proxy settings. The certificate problem comes from decryption: the self-hosted Agent Proxy (public beta) decrypts HTTPS with an interception certificate authority (CA) that your sessions trust. A tool that keeps a trust store of its own needs the proxy's CAs added to that store.